**procedure-coding without a CPT connector**

The `procedure-coding` skill in Anthropic's Claude for Healthcare plugin has a fallback for cases where no `cpt_codes` connector is configured. According to its README, the skill then proposes CPT codes from model knowledge and flags them as pending verification against the user's licensed CPT source. The README calls this "the same posture as the standalone `cpt` skill." HCPCS Level II codes have no such fallback, because the skill will not propose them from memory.